**`claude mcp reset-project-choices`**

This Claude Code command resets the approval choices you made for project-scoped Model Context Protocol (MCP) servers, the ones defined in a project's `.mcp.json`:

```bash
claude mcp reset-project-choices
```

Those choices come from a prompt that Claude Code shows for security reasons in interactive sessions before it uses such servers. The prompt isn't universal. In `claude -p` runs, Agent SDK sessions, and cloud sessions outside a project's threads, Claude Code can't display it and loads project-scoped servers without asking.